A high school debate coach wants to give Claude web search before a weekend practice session, and he has no wish to create another account or copy a secret token into a settings screen. The Keenable plugin in the Claude marketplace suits that constraint. Keenable offers web search and clean page extraction through its own hosted MCP server, and its marketplace listing states the access terms in one line: "Keyless: no signup or API key." An API key is a credential that identifies a user to a service. According to the listing, the plugin asks for neither that credential nor a registration, so the coach's step on the listing page is to select "Add to Claude."